**Progress update merged with a new result (Claude API)**

A progress update is a late result with `status` `running` for an async tool call. If it sits in the last `user` message after Claude's response was left out of `messages`, a new running or final result replaces it with one block. That block has the output of both and the new result's `status`:

```json
{
  "type": "tool_result",
  "tool_use_id": "toolu_01",
  "content": "Job 12: 120 of 228 tests done so far. FAILED test_login. 227 passed, 1 failed.",
  "status": "completed"
}
```

Without the merge, the update's output is lost. Words like "so far" can remain, because the API tells Claude a late result's `status`.